The agent-development skill in the plugin-dev toolkit closes its implementation workflow with one piece of advice for anyone building an agent for a Claude Code plugin: "Focus on clear triggering conditions and comprehensive system prompts for autonomous operation." Triggering conditions, written in the agent's `description` field, define when Claude should trigger the agent. The system prompt defines how the agent behaves.